**What do I gain from the AWS-specific client in Anthropic's SDK? It looks like one more dependency when calling Claude Platform on AWS.**

It takes three jobs off your hands. Claude Platform on AWS is the Anthropic-operated Claude API that you reach through your AWS account, and its dedicated SDK client handles the parts that differ from the first-party API:

- It signs requests with AWS Signature Version 4 (SigV4).
- It builds the base URL from your AWS region.
- It sends the `anthropic-workspace-id` header, which identifies the workspace that a request targets.

The client's name depends on the language: `AnthropicAWS` in Python, `AnthropicAws` in TypeScript and `AwsBackend` in Java, for example. One caveat for planning: the SDK client for Claude Platform on AWS is in beta.